Four contractors finish at a media company on the same day, and each reached the company's models a different way. The identity administrator, Sam, needs to know where to cut each one off.

For Claude Code managed through the Enterprise Admin Console, Sam removes their access to the provider or gateway, since removal from the organization doesn't change it. He also takes the step matching each sign-in:

- Gateway or Amazon Bedrock proxy through an identity provider: revoke their sessions at the identity provider.
- In-app Google sign-in: remove their Google account's access to the project.
- In-app Workforce Identity sign-in: revoke their sessions at the identity provider.
- In-app Entra ID sign-in: revoke their sessions in Microsoft Entra ID.

With a gateway, an Amazon Bedrock proxy, or in-app Workforce Identity or Entra ID sign-in, Claude Code can keep using a token it already holds until that token expires.